# Troubleshooting: a TypeScript MCP server breaks after a log line is added

**Symptom.** A Model Context Protocol (MCP) server written in TypeScript, such as the quickstart weather server for Claude for Desktop, stops working after someone adds a startup or debug message.

**Identify the transport first.** A STDIO-based server communicates through standard input and output, and an HTTP-based server answers over HTTP. For the HTTP kind, printing logs to standard output is harmless because it doesn't interfere with HTTP responses, so the log line isn't the cause. For the STDIO kind, continue below.

**Cause.** `console.log()` sends its text to stdout by default. On a STDIO server, that output corrupts the JSON-RPC messages and the server breaks. The function must never be used there.

**Fix.** Search the project for `console.log(` and send each message to stderr instead:

```javascript
// Bad (STDIO)
console.log("Server started");

// Good (STDIO)
console.error("Server started"); // stderr is safe
```

If the project uses a logging library, check its destination. Stderr and files are both suitable for a STDIO server, and stdout is not.

**If the problem remains, check the requirements.** The MCP TypeScript quickstart, which assumes that you know TypeScript and LLMs like Claude, calls for Node.js 24 or higher. It also requires the TypeScript MCP SDK at 2.0.0 or above. These two commands verify the Node.js and npm installation:

```bash
node --version
npm --version
```